Activation data, which shows how many new users first experience a product's core value, has four recommended uses in the metrics-review skill of Anthropic's product-management plugin. Teams track the activation rate for every signup cohort. They measure time to activate, where faster is almost always better. They build onboarding flows that guide users to the activation moment. They also A/B test activation flows and measure the impact on retention, not just on activation rate.